**My ID is real, and Claude's verification still rejected me. What could have gone wrong?**

A genuine ID can still fail the check. Identity or business verification on Claude can be unsuccessful for a number of reasons, including:

- a blurry photo
- a document that can't be read
- an expired ID
- an incorrect business registration number, if you're verifying for an organization
- a technical issue

Start with what you can check yourself: the sharpness of the photo, the legibility of the document, and its expiry date. For business verification, compare the registration number you entered with the organization's records. The verification flow allows multiple attempts.